**Checking a fix locally before you push**

Suppose the hosted Code Review service flagged a problem on your pull request and you have edited the code. That service only posts findings, so verifying the change before pushing happens on your side. Claude Code can run a separate review of your diff in your terminal and, if you ask, write that review's findings into your working tree. The command is `/code-review`, and the flag that applies its findings is `--fix`.